**`stream.detachVideo(userId)` in the Zoom Video SDK for Web**

`stream.detachVideo(userId)` is the Zoom Video SDK for Web call that detaches one participant's video. Here `stream` is the media stream obtained from `client.getMediaStream()`. Once awaited, the call returns either a single element or an array of elements. Removal code therefore tests the result with `Array.isArray(elements)`, then calls `.remove()` on every item of an array or directly on the lone element.

```javascript
// Detach and remove from DOM
const elements = await stream.detachVideo(userId);
if (Array.isArray(elements)) {
  elements.forEach(e => e.remove());
} else {
  elements.remove();
}
```